Olu administers a Linux development server and set up a cleanup script that removes each session's working folder. It works when developers delete sessions themselves, yet leftover folders keep piling up after automatic deletion.

The script is the host's `WorktreeRemove` hook, and this gap is how Claude Desktop behaves: automatic deletion doesn't run the hook.

The hook runs when a user acts. In Claude Desktop 19.28495.1 or later, it runs when a user deletes an SSH remote session that works in a folder the `WorktreeCreate` hook created, unless the folder is a Git worktree with uncommitted changes. In 19.39161.0 or later, on installs without the Enterprise Admin Console, a user can also run it for an archived session by clicking **Delete folder** and confirming. Olu can't count on the hook to clear folders after automatic deletion.